**Attributing Claude Code spend to a tagged project with `attributionProject`**

To have Claude Code spend from the terminal or desktop included in a Claude Enterprise organization's tagged spend, a user adds the project ID to `settings.json` as `attributionProject`. Chat and Cowork within a project are included as well, and Anthropic attaches the `settings.json` step only to Claude Code. All of this is the coverage of project tags, the spend-grouping beta announced on November 6, 2026.